After a week of using her packaged Claude Code instructions for monthly reports, an accountant named Ruth feels that something is off, but she has no method for fixing it. The skill-development skill in Anthropic's plugin-dev plugin covers this in Step 6, Iterate, of its skill creation process. The workflow has four steps:

1. Use the skill on real tasks.
2. Notice struggles or inefficiencies.
3. Identify how SKILL.md or bundled resources should be updated.
4. Implement changes and test again.

SKILL.md is the skill's required instruction file, and bundled resources are its optional scripts, references and assets. The skill-development skill also observes that users may request improvements after testing, and that this often happens right after using the skill, with fresh context of how it performed. For Ruth, that moment comes just after a report run.